**Q: Can a Claude API federation rule from org A be enabled on a workspace in org B?**

No. For `POST /v1/organizations/federation_rules/{federation_rule_id}/workspaces`, the Claude API's beta Add Federation Rule Workspace endpoint, the federation rule and the workspace must both belong to your organization, the one making the call. That condition covers both inputs: the rule identified by `federation_rule_id` in the path and the workspace identified by `workspace_id` in the body. Pairing your own rule with another organization's workspace doesn't satisfy it, and neither does pairing your own workspace with someone else's rule. Before sending the request, confirm that both IDs come from the same organization as your `org:admin` OAuth access token.